# Verifying a modernization with `modernize-verify`

The code-modernization plugin for Claude Code, published in the anthropics/claude-plugins-official repository, includes a command that checks whether modernized code behaves like the legacy code it replaces:

```
/code-modernization:modernize-verify <system> [module]
```

The command re-checks the work independently and gives each module one of three verdicts: **PROVEN**, **PARTLY PROVEN** or **NOT PROVEN**. It belongs after one of the three build commands, `transform`, `uplift` or `reimagine`, and ideally in a fresh session. The reason is that whatever the build left behind is treated as a claim, and verification means running it again.

Claude does not choose the verdict. A script computes it from fixed rules, which are written into the output, and it counts only the tests in files it parses itself. The command therefore instructs Claude to keep the result file or raw log of every test run and every canary run (a run against a deliberately broken copy), and never to type a count into `test-runs.json`.

Where the command looks depends on the kind of move. With `$system` standing for the system's name, a rewrite consists of each folder in `modernized/$system/`. A same-stack uplift is the working copy `modernized/$system-uplifted/`, whose units are named in `BASELINE.md`. A reimagine consists of each service in `modernized/$system-reimagined/`. A folder with nothing but test code and its build files, such as a parity harness, is listed as not judged and plays no part in the verdict.

Several limits bind Claude throughout. It is told to write nothing in `legacy/`, to hand-edit no built code, test, output or result to improve a verdict, and to tick or approve nothing a person owns. Before running a suite or the legacy code, it must read the configured databases and services, and stop to ask if any is not local or throwaway.